`providerChainResolver` is an option of the `AnthropicBedrock` client in the Anthropic SDK for AWS Bedrock (`@anthropic-ai/bedrock-sdk`, for TypeScript and JavaScript). It gives the client a custom credential resolver, meaning code of the developer's own that supplies AWS credentials. The option is intended for non-Node environments, such as Vercel Edge Runtime, where the default AWS credential provider chain isn't available.

```js
import { AnthropicBedrock } from '@anthropic-ai/bedrock-sdk';

const customCredentialProvider = async () => {
  return {
    accessKeyId: 'your-aws-access-key-id',
    secretAccessKey: 'your-aws-secret-access-key',
  };
};

const client = new AnthropicBedrock({
  awsRegion: 'us-east-1',
  providerChainResolver: async () => {
    return customCredentialProvider;
  },
});
```